`effort-2025-11-24` and `interleaved-thinking-2025-05-14` are beta headers that Messages API code from Claude Opus 4.5 or earlier removes when it moves to Claude Fable 5.2. A third header goes with them and has a follow-up step:

```text
fine-grained-tool-streaming-2025-05-14
```

After deleting that one, turn on fine-grained streaming for each user-defined tool that needs it. The same group of migration steps also says to parse tool input with a standard JSON parser.